Tomás, a hobbyist cataloguing his vinyl records, launches his record-lookup program with a shell script, waits a few seconds, and then starts his chatbot, hoping the timing works out.

His lookup program is a Model Context Protocol (MCP) server, so the TypeScript MCP SDK (2.0.0 or higher) makes the script unnecessary. `StdioClientTransport` takes the command that starts the server. Calling `connect` on the `Client` then does three things: it launches the server as a subprocess, communicates with it over stdio (standard input and output), and agrees a protocol version with it.

```typescript
import { Client } from "@modelcontextprotocol/client";
import { StdioClientTransport } from "@modelcontextprotocol/client/stdio";

const mcp = new Client(
  { name: "mcp-client-typescript", version: "1.0.0" },
  { versionNegotiation: { mode: "auto" } },
);
const transport = new StdioClientTransport({
  command: "node",
  args: ["records.js"],
});
await mcp.connect(transport);
```

In the MCP client tutorial for TypeScript, that connection remains open until the client class's `cleanup` method closes it.